**Reading a settings file line by line: three hosts, three purposes**

This `mcp` block comes from an illustrative self-hosted Claude Managed Agents server. It controls which Model Context Protocol (MCP) servers, the providers of agent tools, may be contacted.

```yaml
mcp:
  allowed_hostnames:
    - wiki.internal.example.com
    - 10.20.0.15
    - auth.example.com
  private_hostnames:
    - wiki.internal.example.com
```

**`mcp:`** appears once. The file already had this section when the newer hosts arrived, so they were added to it.

**`wiki.internal.example.com`** shows up under both keys. It resolves to an address in `192.168.0.0/16`, and a private hostname has to be in `mcp.allowed_hostnames` as well as `mcp.private_hostnames`, where it's written without a port. The team controls this name's DNS records. That is the condition for marking a name private, because whoever edits the records could point the server at other private addresses.

**`10.20.0.15`** is an MCP server whose DNS records the team doesn't control, so it's listed by IP address. The agent's MCP server URL uses this address, and the MCP server's certificate must include it. Before adding the line, the team confirmed that it trusts its other allowed MCP servers, which are able to redirect requests to a listed address.

**`auth.example.com`** hosts the OAuth token endpoint for the wiki's MCP server, whose tokens are kept in an `mcp_oauth` vault credential. Remove this line and the access token can't be refreshed, so the agent loses access at expiry. Storing the credential also requires an encryption key or a secret manager, or the server refuses it. Kubernetes and Docker Compose installs set the key.

After editing these lists, apply the change.